A small architecture practice has just been given access to an AI workspace, and the office manager opens it without knowing what to try first. His uncertainty is the usual one. Anthropic says that the most common question it hears from new teams exploring Claude Cowork is some version of "where do I even start?" In its guide "Deploying Claude across your organization," Anthropic gives the most useful answer it has found: think of Claude Cowork adoption as a ladder of five levels, Level 0 through Level 4, with each rung building on the one below. For the office manager, the bottom rung is simple. At Level 0 he uses Cowork as a chat Q&A, connecting Slack or Drive, asking a question and getting an answer. Building documents, writing skills, scheduling them and departmental plugins come on the higher rungs.